# ChatPlace and the Two Ways AI Failed Solo Creators

ChatPlace is a software startup based in the EMEA region that sells an AI growth platform to content creators: bloggers, coaches, fitness trainers, beauty experts and small business owners who run their businesses primarily from a phone. According to Anthropic's Claude Platform case study, its products analyze creators' Instagram accounts and run content production, audience communication and lead conversion on autopilot for 100,000 monthly active users.

The team believed that AI was letting these creators down in two specific ways.

**Voice.** In early experiments with other models, ChatPlace got responses that audiences immediately read as robotic. When that happened, the trust between a creator and their paying customers and followers eroded. The team found that generic chatbot text was worse than having no chatbot at all.

**Access.** Tools that could theoretically help demanded extensive prompt engineering, the craft of writing instructions for a model, and most creators didn't have time to develop that skill. CEO Ilia Pankratov, describing the coaches, nutritionists and beauty bloggers the company serves, said: "Few people understand how to do this well."

ChatPlace tested multiple model providers before it settled on Claude Opus, Sonnet and Haiku. Three capabilities decided the matter: conversational authenticity, multi-step workflow execution, and context across long sessions. The case study reports that other models lost context mid-sequence in agentic workflows or degraded over long conversations, while Claude held across all three. The versions it names in ChatPlace's architecture are Claude Sonnet 4.6, Claude Haiku 4.5 and Claude Opus 4.7.